An engineer at a wireless startup has five questions before a board meeting. Has anyone published this idea before? Could the product run into someone else's patents? Who holds patents across the field? Does a rival's device appear to use the company's patent? Is a given patent essential to an industry standard?

The IP Author plugin for Claude runs a guided workflow for each kind of question. Prior-art research looks for earlier publications, and freedom-to-operate research looks for patents that a product might conflict with. Patent-landscape research surveys a field, while evidence-of-use research looks for signs that a patent is being used. SEP-essentiality research concerns standard-essential patents (SEPs). These five workflows draw on a plugin built to search and analyze IP Author's 183-million-publication global patent corpus and US prosecution data. According to its Claude marketplace listing, the results are research support, not legal opinions, and qualified counsel should review them.